# Questions and answers: optional fields when creating a Managed Agents session

These answers concern the CreateSession request in Claude Managed Agents, which is in beta under `managed-agents-2026-04-01`. The Python and TypeScript method is `client.beta.sessions.create`, and Go uses `client.Beta.Sessions.New`.

**What can the body hold beyond `agent` and `environment_id`?**
Those two are required. Seven more fields are available: `title`, `async_tools`, `resources`, `initial_events`, `vault_ids`, `budget` and `metadata`. The `async_tools` field is an object, `{"type": "enabled"}`.

**Can the session receive its first instruction as it is created?**
Yes. Put a `user.message` event in `initial_events`, and its `content` holds text blocks:

```json
"initial_events": [
  { "type": "user.message", "content": [{ "type": "text", "text": "Review the auth module." }] }
]
```

The array takes at most 50 events, and sending it starts the agent loop in the same call. Only `user.message` and `user.define_outcome` events are accepted there.

**How is a spending cap written?**
The `budget` object has the type `limit` and a `max_list_cost` made of an amount and a currency:

```json
"budget": {
  "type": "limit",
  "max_list_cost": { "amount": "2500", "currency": "USD" }
}
```

**Is that cap $2,500?**
No, it is $25.00. The `amount` is expressed in cents and sent as a string, so a $5 cap is `"500"`. `USD` is the only currency.

**Can a budget be attached after creation?**
A budget set at creation can later be changed or removed through a session update. A session created without one cannot have one added.